`roadtrip-planner`, written with a hyphen, is the directory name of the road trip planner app in the anthropics/claude-quickstarts repository. The old directory for this Claude Managed Agents example in anthropics/claude-cookbooks was `roadtrip_planner`, with an underscore. The renamed directory is one of three things that changed when the example moved between the two repositories.

```
claude-cookbooks:   managed_agents/roadtrip_planner
claude-quickstarts: managed-agents/roadtrip-planner
```